Suppose an MCP server with semantic versions such as `1.0.0` then publishes the non-semantic version `2025-06-18`. The MCP Registry cannot parse the new string as a semantic version, so it marks it "latest". A service aggregating registry listings should then rank `2025-06-18` as later, because of the recommended aggregator rule that whichever of two compared versions is marked "latest" counts as the later one. The rule is a SHOULD, and it heads the list of comparison rules. Since the MCP Registry is still in preview, breaking changes or data resets are possible before general availability.